# How to Set Up a First Claude Code Hook on macOS

A hook is a shell command that Claude Code runs automatically at a given lifecycle event. These steps add one that shows a desktop alert when Claude is waiting on you.

**1. Edit the settings file.** Open `~/.claude/settings.json`, creating it if it does not exist, and add a `hooks` block. The event name, `Notification`, is a key in that block. It holds an array of entries, each made of a `matcher` and a `hooks` array of `type`/`command` objects.

```json
{
  "hooks": {
    "Notification": [
      {
        "matcher": "",
        "hooks": [
          {
            "type": "command",
            "command": "osascript -e 'display notification \"Claude Code needs your attention\" with title \"Claude Code\"'"
          }
        ]
      }
    ]
  }
}
```

If you prefer not to write JSON, describe the behavior you want in the Claude Code CLI and ask Claude to write the hook.

**2. Confirm it is listed.** Enter `/hooks` at the Claude Code prompt. The hooks browser opens, and the new hook appears under `Notification`. Press `Esc` to go back to the CLI.

**3. Trigger it.** Press `Shift+Tab` until the status bar reads `⏸ manual mode on`. Ask Claude for something that requires permission, then switch to another window. A notification should arrive.

**4. Grant permission if nothing shows.** `osascript` sends notifications through the built-in Script Editor app. Without notification permission for that app, the command fails silently, and macOS never asks you to grant it. Run this once in Terminal:

```bash
osascript -e 'display notification "test"'
```

Nothing appears yet, but Script Editor now shows up in System Settings > Notifications. Turn on Allow Notifications for it and rerun the command to confirm.